Three PDFs landed in Priya's inbox at the veterinary practice she runs: a supplier contract, an equipment order form and a journal article on feline nutrition. She plans to look at each with Claude and is unsure what help to ask for once they are on screen.

With the PDF Viewer plugin from Anthropic's knowledge-work-plugins repository, the `/pdf-viewer:open` command tells Claude to offer next steps after displaying a PDF, chosen by document type.

For a contract or report, the suggested offer is "Want me to highlight key sections or add review notes?" A form gets "This has fillable fields — shall I help you fill it?" An academic paper gets "Shall I walk through and annotate the key findings?"

Priya's contract falls under the first offer, her order form under the second and her article under the third.